Autofix and Autotune are features of Tines 3B, the enterprise AI platform powered by Claude. They propose repairs and improvements to software, and the proposals are put forward for review. Tines 3B also keeps an execution history, which teams can use to investigate failures. Together these capabilities serve the goal of keeping software running reliably.